Claude Haiku 5.5 is the model behind risk detection in self-hosted Claude Managed Agents. Risk detection runs checks that review agent sessions, and each review within a check is a call to Claude Haiku 5.5. Those calls go through your server's inference provider. To see what the model costs on the Claude API, look up Claude Haiku 5.5 in the model pricing rates.